**Decision guide: before changing Sentry issues in bulk**

The Sentry API reference in the `sentry-api` skill of Anthropic's claude-tag-plugins repository gives rules that bear on any bulk change at `/api/0/organizations/{org}/issues/`, where `{org}` is the organization slug.

**Is the operation a DELETE?** Deleting issues runs asynchronously and cannot be undone.

**How are issues selected?** `?id=1&id=2` names specific issues by numeric ID. A `query=` selector on a bulk PUT reaches every issue that matches, so the reference says to double-check its scope with a GET first:

```
GET /api/0/organizations/acme/issues/?query=is:ignored
```

With neither selector, the bulk call changes or deletes up to 1,000 unresolved issues, and an empty `query=` matches resolved issues too.

**Does the preview GET have more pages?** List endpoints paginate with cursors delivered in a `Link` response header. The reference says to request the `rel="next"` URL exactly as given and not to build cursors by hand.

**Slug or number for the project filter?** URL paths use slugs for organizations and projects, and numeric or hex IDs for issues, events, rules and members. Per current docs, the `project` parameter on `issues/`, `events/` and `stats_v2/` accepts either the numeric project ID or the slug. The reference prefers the numeric ID because it is more robust across older self-hosted versions; IDs come from `/api/0/organizations/{org}/projects/`.

**Which permissions does the token carry?** An organization auth token can be limited to specific permission sets. The scopes listed as common are `org:read`, `member:read`, and the pairs `project:read` and `project:write`, `event:read` and `event:write`, `alerts:read` and `alerts:write`.